**Q: My chat logs are messy. Some open with the bot's greeting, some trail off on a customer message, and customers often send two messages in a row. Is that okay as finetuning data for Claude on Amazon Bedrock?**

Those logs need cleaning first. The August 2024 Claude Cookbook tutorial on finetuning Claude 3 Haiku on Amazon Bedrock sets four rules for the `messages` list in each training example:

- It contains at least two messages.
- The first message is from the "user".
- The last message is from the "assistant".
- User and assistant messages alternate.

A log that opens with the bot's greeting breaks the second rule, one that ends on the customer breaks the third, and back-to-back customer messages break the fourth. The shortest valid list is one user message followed by one assistant message.